`Thinking`, the `MessageCreateParams` property that configures thinking in the Anthropic C# SDK, is declared as `ThinkingConfigParam?`. That type converts implicitly from the concrete variant classes, such as `ThinkingConfigAdaptive`, so a variant instance can be assigned directly. No wrapper object has to be constructed around it. This request to Claude Opus 5.6 shows the direct form.

```csharp
using Anthropic.Models.Messages;

var parameters = new MessageCreateParams
{
    Model = "claude-opus-5-6",
    MaxTokens = 16000,
    Thinking = new ThinkingConfigAdaptive { Display = Display.Summarized },
    Messages = [new UserMessageParam { Content = "Solve: 64 * 129" }],
};
```